Two-way sync was the plan at a craft brewery group: when someone removes a Claude conversation from the company knowledge base, the job would remove the original session too. The developer cannot find a delete call for sessions, because there is none.

In the Compliance API for Claude Enterprise organizations, both session families are read-only. The local session endpoints (sessions on users' machines) and the remote session endpoints (sessions in the cloud, plus Claude Tag) list sessions and return transcripts, and neither can delete a session. The sync should therefore run one way, from the API into the knowledge base.

One Compliance API action does remove sessions indirectly. Deleting a project in the new projects experience through the API also deletes that project's remote sessions, and their transcripts cannot be recovered through the Compliance API. If the job ever deletes projects, it should export the transcripts it wants first.